Kenji runs operations for a subscription business. His monthly summary calculates cleanly, yet one chart shows a sudden cliff in signups and a retention figure above 100%. He wonders whether the numbers are believable at all.

The reasonableness checks in the pre-delivery QA checklist of `/validate-data`, from the data plugin in Anthropic's knowledge-work-plugins repository, test plausibility in five ways. Magnitude asks whether numbers sit in a plausible range: revenue isn't negative, and percentages fall between 0 and 100%. Trend continuity looks for unexplained jumps or drops in time series. Cross-reference compares key numbers with dashboards, previous reports or finance data. Order of magnitude asks whether total revenue is in the right ballpark and user counts match known figures. Edge cases probe boundaries such as empty segments, zero-activity periods and new entities.

Kenji's retention figure fails magnitude, and his cliff fails trend continuity until explained.